Twenty-six is the number of tools in one energy commodity plugin in the Claude marketplace. Between them, the 26 tools handle spot prices, historical prices and futures, and they also cover alerts and market briefs. The plugin that offers this set is OilPriceAPI, whose subject is oil, gas and commodity prices.